Design system support in the Design and Slides beta, announced November 19, 2026, lets Claude follow a design system when it works in Claude Desktop with a third-party provider. The design system can come from two places: the user adds it on their computer, or an admin publishes it as a plugin. This part of the beta requires Claude Desktop version 5.11492.0 or later.